An associate at a mid-size firm gets good redline language from Claude, then spends an hour pasting it into Word so opposing counsel can see the edits. He also keeps digging out earlier markups and precedent clauses to give Claude context.

Two connectors for Claude Cowork address these chores. The Microsoft 365 connector lets Claude draft redlines as tracked changes in the Word file and save to SharePoint. The iManage connector lets Claude read the incoming draft, prior redlines and the precedent library from the matter workspace.

One covers where the edits end up, and the other covers what Claude reads before drafting. The associate adds a separate connector for each tool he wants Claude to use, and permissions and access stay under his control.